Code that reads `id` or `processed_at` from every event on a Claude Managed Agents stream needs a special case once live previews, the events sent while the model is generating, are switched on. Two event types have neither field of their own. They refer only to the event they preview, through an identifier equal to the buffered event's `id`. If the final `agent.message` has the ID `sevt_01abc...`, that string appears at `event.id` in `event_start` and at `event_id` in every `event_delta`.